A second setting changes when an admin attaches an AWS KMS key to a workspace on Claude Platform on AWS through customer-managed encryption keys (CMEK). Unless the workspace already had it enabled, the attachment switches on Access Transparency. No option exists for disabling it afterwards, and the key attachment itself is also permanent, so an admin should accept both outcomes before confirming.